`content` and `signature` are the two fields that carry data in a `compaction` block, the object returned by on-demand compaction (Claude API beta, header `compact-2026-09-04`) when an application asks for a conversation summary. `content` is the summary in readable text, and `signature` comes with it. Being readable does not make the text editable: future requests must include the block precisely as the API delivered it.

```json
{
  "type": "compaction",
  "content": "Summary of the conversation: ...",
  "signature": "EuYBCkQY..."
}
```